The `text` field of `ComputerScrollInput`, the input for the `scroll` action in the Claude Messages API computer toolset, names a key combination to hold down while the scroll action runs. It is an optional string and may be null. Example values are `"ctrl"`, `"shift"` and `"ctrl+shift"`. The following input holds ctrl during an upward scroll:

```json
{
  "scroll_amount": 4,
  "scroll_direction": "up",
  "text": "ctrl"
}
```